**Q: I gave Claude my own slide titles and a list of six competitors for a landscape deck. I figure the competitive-analysis skill treats those as suggestions and will polish the wording. Is that right?**

No. In Anthropic's financial-services repository, the Market Researcher plugin's competitive-analysis skill has a group of final checks called prompt fidelity, and they treat your specifics as fixed. Claude is told to confirm that slide titles match what you specified verbatim, so your wording should appear unchanged. It also checks that charts appear where you said chart and tables where you said table, that every competitor, year and data point you listed is present, and that exact values and formats are as you specified. All six of your competitors have to be in the deck.